**The `beta:` prefix in the `ant` CLI**

`beta:` is the namespace for beta resources in `ant`, the Claude API's command-line tool. Agents, sessions, deployments, and environments are among the resources that live there.

```bash
ant beta:agents retrieve --agent-id agent_01...
ant beta:sessions:events list --session-id session_01...
```

Each command in this namespace sends the appropriate `anthropic-beta` header for its resource automatically. The `--beta <header>` flag is only for overriding that default, for example to opt into a different schema version.